**Decision guide: does the PropertyMe plugin cover the data you want in Claude?**

This guide is for a PropertyMe user who is weighing the PropertyMe plugin, an entry in the Claude marketplace that connects PropertyMe to Claude.

*Start with the kind of data you need.* According to the plugin's listing, "Connected data includes properties, jobs, tasks, inspections, contacts and more." If your interest lies in inspections or contacts, both are named outright. The same holds for properties, for jobs and for tasks.

*Consider data outside those five kinds.* Because the listing ends its list with "and more", the five named kinds are not the whole of what the plugin connects. A kind of data that is missing from the five is therefore not named by the listing, and it is not ruled out either.

*Compare your goal with the stated purpose.* The listing says that connecting PropertyMe to Claude lets users access deeper insights and get more from their portfolios. A user who wants insight into a portfolio has the goal that the listing describes.

*Check the plugin's status.* In the Claude marketplace, PropertyMe is marked as an Anthropic verified plugin.